**Is there anything like an "only if unchanged" check when saving an agent in Claude Managed Agents? I'd hate to stomp on a coworker's edit.**

Yes, the `version` field on the update request does this (it's spelled `Version` in the C# and Go SDKs). Send the version number you saw when you last read the agent. If the agent is still at that version, your update goes through. If your coworker's change has moved it to a newer version, the request returns a 409 error and their work stays intact. The field is optional in Claude Managed Agents (beta), so the check only happens when you include it, and any value you supply must be at least 1.